Every morning the receptionist at a veterinary clinic opens claude.ai, types in the day's visit notes, and copies the resulting owner-friendly summaries into the clinic's appointment software by hand. The clinic's part-time developer wants the software to do this by itself and worries that a programmable version would run a different model.

Claude Platform removes the copying step. It gives programmatic access to the same Claude models that are used in claude.ai and Claude Code. A developer builds with them in one of two ways. The Messages API is direct access to the models and is best for single-turn responses and low-level control. Claude Managed Agents is a prebuilt agent harness on managed infrastructure, best for complex, long-running agents. Turning one visit note into one summary is a single-turn job, so the developer calls the Messages API from the appointment software.